**Is on-demand tool loading worth it for this school assistant?**

School office staff use an assistant on the Claude API for timetables and room bookings. It began with four small tools; a plan to connect several MCP servers will add many more, most of them needed once a term. Every definition would ride along in every request.

Tool search addresses this. The developer sets `defer_loading` on the rarely-used tools, and their definitions load only when Claude needs them. Size decides whether it pays: savings begin once tool schemas run past roughly 10K tokens, which MCP servers reach fast. With only the original four small tools, the search step is overhead.

Deferring can also add discovery turns, so cost per completed task should be validated against an eval. Editing `tools` restarts the cache for conversations in flight, so the change is best applied to new conversations.